`forceRemoteSettingsRefresh`, the Claude Code managed setting that holds CLI startup until server-managed settings are freshly fetched, defaults to `false`. While it is unset or `false`, developers might start a session before the fetch succeeds. A Cloud gateway session is the exception: even when the key is left unset, it waits, and it exits if the gateway can't be reached.